**Does the Claude Primary Owner have to be a real person?**

*I run IT for a company setting up Claude Enterprise. People change jobs around here, and I'd rather not attach the top role to one employee. Is that allowed?*

Yes. On Claude Team and Enterprise plans, the organization's Primary Owner can be a service account, meaning an account that isn't tied to an individual user. You don't have to name a specific employee. Two conditions still apply to that account. The organization gets only one Primary Owner, so the service account would be the sole holder of the role, and its seat uses one of your plan's licenses. It would also be the only account able to provision new seats, request data exports and request Primary Ownership transfers.